On a live sports commentary screen, text from Claude appears word by word. When the feed goes silent partway through, viewers stare at half a sentence for minutes, and the Ruby developer wants the failure to surface sooner so the app can start over.

The Anthropic Ruby SDK has a limit for exactly this case. Once a stream has started, it fails by default after 5 minutes without data. The `stream_idle_timeout` option changes that period. It takes seconds, or `nil` to remove the limit, and it can go on the client or in `request_options`.

```ruby
anthropic = Anthropic::Client.new(stream_idle_timeout: 30)
stream = anthropic.messages.stream(
  max_tokens: 1024,
  messages: [{role: "user", content: "Comment on the last play."}],
  model: Anthropic::Model::CLAUDE_OPUS_5_6
)
stream.text.each { |text| print(text) }
```

The separate `timeout` option behaves differently. Whether set on the client or in `request_options`, it ends any stream that runs longer than its value.